A university's systems administrator delivers desktop settings from a central server. She added the address of her Microsoft Foundry proxy, which lives on a different host than that server, and the app behaves as if the address never arrived.

Claude Desktop on 3P (Claude Desktop with a third-party inference provider) treats `inferenceFoundryBaseUrl` as origin-pinned. When a bootstrap server, the server at `bootstrapUrl` that delivers configuration values, supplies this URL, it must share the origin of `bootstrapUrl`. Otherwise Claude Desktop drops it.

She has three ways forward. She can serve the proxy from the same origin as `bootstrapUrl`. She can set `bootstrapOidc`, which lifts the limit. Or she can set `inferenceFoundryBaseUrl` somewhere the limit doesn't apply: an MDM profile, the local configuration file or the Enterprise Admin Console. A value delivered by bootstrap may also need the user's approval.